Before approving a new tool for his corporate development team, Dmitri, an operations manager, wants a plain inventory of what comes with it. The team has asked for the Grasp plugin for Claude, which provides deal-work workflows, and he needs to know how many parts it has and what each is called.

The marketplace listing for Grasp shows six skills under "What's included":

- `company-lookup`, for one specific company
- `competitive-mapping`, for a competitive map of a market
- `creating-tables`, for long lists of companies, buyers, investors or transactions
- `finding-contacts`, for person-level outreach contacts
- `monitoring`, for Grasp company monitors and monitored values
- `screening-and-shortlisting`, for narrowing tables into qualified or ranked outputs

Each skill comes with its own description of when it should be used, so Dmitri can compare those six names with the jobs his team does.